**Q: There are hundreds of traces from my Claude app's eval run. Where does the analysis start?**

Start from the scores. In eval hill-climbing, the analyzer subagent receives the train-split rows of `results.jsonl`, where each row carries the case's full `grade` dict and so every metric's per-case score, together with the matching transcripts. It finds the cases doing worst on the round's target metric and reads them beside a couple of the best ones for contrast. Comparing the two groups helps it name the single behavior that most often costs the metric. Only train rows and train transcripts are handed over, since the held-out test cases are never read when choosing a change.